# How to set and clear a channel's Claude Tag settings

The beta Claude Tag API uses one object for setting a Slack channel up and another for changing settings later. These steps follow a channel through both.

**1. Set the channel up.** The settings in a request that sets up a Slack channel form a `BetaClaudeTagSettingsCreate` object. Any setting left out of it is not set, and any setting sent as null is cleared.

**2. Choose a reply mode on the channel.** The reply mode, `BetaClaudeTagReplyMode`, describes how Claude takes part in a Slack channel, and a channel alone stores one. The types are `BetaClaudeTagReplyModeAutomatic`, `BetaClaudeTagReplyModeMentionOnly`, `BetaClaudeTagReplyModeAlwaysAwake` and `BetaClaudeTagReplyModeThread`. More types can be added.

**3. Change only the settings you mean to change.** Changes go in a `BetaClaudeTagSettingsUpdate` object. Here, leaving a setting out keeps it unchanged.

**4. Send null to return a setting to inheritance.** In an update, null clears the setting so that it is inherited. This update object clears `model` and touches nothing else:

```json
{ "model": null }
```

**5. Check the result.** In a `BetaClaudeTagSettings` object read without `include_inherited`, a null setting is one that is not set on that settings level and is inherited. After the update in step 4, the channel's `model` is null in that view.

Omission is where the two request objects differ: it means "not set" in `BetaClaudeTagSettingsCreate` and "unchanged" in `BetaClaudeTagSettingsUpdate`.